# Code review: a launcher script for Claude Code

The submitted shell script:

```bash
claude $ARGS --bg -p "$TASK"

claude -p "$TASK" \
  --append-subagent-system-prompt "$RUN_NOTES" \
  --append-subagent-system-prompt-file base.txt
```

**Comment 1: remove `-p` from the first command.** `--bg` and `-p` conflict. The author wants a background session, and `--bg` accepts the prompt as its positional argument, so `-p` is unnecessary. If the goal had been printed, non-interactive output, the right edit would be the opposite one: drop `--bg` and run `claude -p "$TASK"`.

**Comment 2: move `--bg` to the front.** It currently follows arguments that this script doesn't control. If Claude Code can't tell whether `--bg` (or `--background`) is the flag or text, it starts nothing, prints `Couldn't tell whether --bg is a flag or text here, so nothing was started.`, and exits with code 1.

**Comment 3: the second command never starts a session.** It passes a flag and its file form together, and `claude` exits with code 1:

```text
Error: Cannot use both --append-subagent-system-prompt and --append-subagent-system-prompt-file. Please use only one.
```

To keep both the fixed file and the per-run notes, merge them into one file before launching.

**Comment 4: this pair differs from the other system prompt pairs.** From v2.1.283, `--system-prompt` combines with `--system-prompt-file`, and `--append-system-prompt` combines with `--append-system-prompt-file`. Earlier versions exited with code 1 for those pairs too, naming the pair in the message. The subagent pair still conflicts.

The revised script:

```bash
claude --bg --name nightly-audit "$TASK"

cp base.txt merged.txt
printf '\n%s\n' "$RUN_NOTES" >> merged.txt
claude -p "$TASK" --append-subagent-system-prompt-file merged.txt
```